A merchant who wants duties and taxes calculated from within Claude can rely on the tool `duties-and-taxes_Create_a_duties_and_taxes_calculation`. Delivery options at checkout are the subject of two dynamic checkout tools, `dynamic-checkout_checkout_api_get_delivery_options` and `dynamic-checkout_checkout_api_post_delivery_options`. The three tools come with the Sendcloud plugin, listed in the Claude marketplace, which connects a Sendcloud shipping account to Claude.